Who does the Claude API see as the caller? For code that relies on CLI sign-in on your own computer, the caller is you, the person who logged in. A CI job that uses Workload Identity Federation appears under a different kind of identity, one that has a name and belongs to the organization but corresponds to no human being. Claude Platform calls that identity a service account.